SEP-2575 ("Make MCP Stateless"), a Model Context Protocol proposal created on 2025-06-18, has five authors: Jonathan Hefner, Mark Roth, Shaun Smith, Harvey Tuch and Kurtis Van Gent. Van Gent is also listed as its sponsor. The pull request associated with the proposal is #2575 in the `modelcontextprotocol/modelcontextprotocol` repository on GitHub, so the pull request number matches the SEP number.